**Q: A teammate told me that the ClickUp plugin for Claude can only look tasks up and can't change anything. Is that right?**

No, your teammate is mistaken. The ClickUp plugin in the Claude marketplace provides four task tools, and only two of them are for lookup: `getTaskById` retrieves a task by its ID, and `searchTasks` searches for tasks. The other two write to ClickUp, since `createTask` makes a new task and `updateTask` changes an existing one. A fifth tool, `addComment`, adds comments. The plugin's listing on claude.com also names creating tasks and adding comments among the things you can do through natural language commands.